**Who executes the tool in a hand-written Claude agent?**

The developer's program does. A Claude API response supplies a tool name and structured input in a `tool_use` block, and your Python code has to turn that into action. It compares the name against each tool it supports, pulls values like the event title out of the input, and produces an error object when no comparison matches. Anthropic's tutorial puts this logic in a function called `run_tool`, invoked as `run_tool(block.name, block.input)`.

```python
def run_tool(name, tool_input):
    if name == "create_calendar_event":
        return {"event_id": "evt_123", "status": "created", "title": tool_input["title"]}
    return {"error": f"Unknown tool: {name}"}
```